**Once I added tools to my Claude request, the `content` array started mixing `tool_use` entries in with the prose. How do I print just the prose for my log, all of it?**

Iterate over the array and filter on `type`. With the Claude Messages API response stored in `response`:

```bash
echo "$response" | jq -r '.content[] | select(.type == "text") | .text'
```

The filter has three stages. `.content[]` emits each block in turn, `select(.type == "text")` drops every block of another type, such as `tool_use`, and `.text` pulls out the string. You get the text of every text block in the response, where the `first(...)` variant would stop after one. The `-r` option prints the strings without JSON quotes.